**Q: My C# request to Claude uses `BetaClearToolUses20250919Edit`, and I set `Betas = ["compact-2026-01-12"]` since it's the newer date. That covers it, right?**

That flag is the wrong one for this edit. `compact-2026-01-12` belongs to compaction, which uses a different type, `BetaCompact20260112Edit`. Context editing with `BetaClearToolUses20250919Edit` needs this instead:

```csharp
Betas = ["context-management-2025-06-27"],
```

Pick the flag by the edit type you use in the Claude C# SDK, not by which date is later:

- `BetaClearToolUses20250919Edit` (context editing) pairs with `context-management-2025-06-27`.
- `BetaCompact20260112Edit` (compaction) pairs with `compact-2026-01-12`.

Since context editing is beta, the request also goes through `client.Beta.Messages.*`, using the `MessageCreateParams` class from `Anthropic.Models.Beta.Messages`.